"FACT CHECK REPORT" is the title of the output template in the `/fact-check` command of the research agent in Anthropic's claude-agent-sdk-demos repository. Its header has three fields. Claim repeats the original claim, Verdict takes one of five values, and Confidence takes one of three levels:

```
Claim: [Original claim]
Verdict: [TRUE / FALSE / PARTIALLY TRUE / MISLEADING / UNVERIFIABLE]
Confidence: [HIGH / MEDIUM / LOW]
```